**Where did the workbook go?**

Claude finishes building a spreadsheet with the `xlsx` Agent Skill, and the application needs to hand it to a user. The workbook was saved in the execution container, and what the Messages API response carries is a file ID, with a separate ID for each generated file. A follow-up call exchanges the ID for the file:

```
GET /v1/files/{id}/content
```

Python SDK code does the same with `client.files.download(file_id)`. Both forms are part of the Files API.